**Prototype log: a library-catalogue assistant in PHP, day one**

*09:10.* Installed Anthropic's official PHP SDK. The command pulls in two packages, with Guzzle as the second:

```bash
composer require "anthropic-ai/sdk" "guzzlehttp/guzzle"
```

*09:25.* Exported `ANTHROPIC_API_KEY` and ran a smoke test on the Claude API with Claude Opus 5.6. The key appears nowhere in the file, because `new Client()` reads it from the environment. An `ant auth login` profile or another configured credential would have served as well.

```php
use Anthropic\Client;

$client = new Client();

$message = $client->messages->create(
    model: 'claude-opus-5-6',
    maxTokens: 16000,
    messages: [
        ['role' => 'user', 'content' => 'What is the capital of France?'],
    ],
);

foreach ($message->content as $block) {
    if ($block->type === 'text') {
        echo $block->text;
    }
}
```

The loop echoes every text block in the reply. Putting `break;` after the `echo` would stop it at the first one.

*10:40.* The assistant needs a tool to look up books. The Agent SDK is not available for PHP, which leaves the SDK's beta tool runner, `$client->beta->messages->toolRunner()`, as the first candidate.

*13:15.* Learned that production will run on Microsoft Foundry. That client has a private constructor and needs a `baseUrl` or a `resource`:

```php
use Anthropic\Foundry;

$client = Foundry\Client::fromEnvironment(
    baseUrl: 'https://<resource>.services.ai.azure.com/anthropic/v1',
);
```

*13:40.* This removes the tool runner from the plan. `Foundry\Client` has no `->beta` through at least SDK 1.22.0, and the Amazon Bedrock `MantleClient` shares that gap. The book lookup will be written as a manual tool loop from the start.